Porting a structured outputs model from PHP to Java changes which fields are optional. A property such as `public ?int $sequelYear;` is optional under the Claude PHP SDK, because nullable `?type` properties map to optional fields there. The obvious Java translation doesn't keep that behavior:

```java
static class Film {
    public String title;

    @JsonProperty(required = false)
    public int sequelYear;
}
```

Both `title` and `sequelYear` come out required. Schemas that the Claude Java SDK derives from classes always require every property, and the `false` passed to `@JsonProperty(required = false)` is ignored.